**Checking `claude-sonnet-5-6` before building a terminal assistant**

Before building a terminal assistant on `claude-sonnet-5-6`, a developer will want to know that the model can request shell commands. It can, as can `claude-sonnet-5-5` and `claude-sonnet-5`. Other options include `claude-haiku-5-5`; `claude-opus-5-6`, `claude-opus-5-5` and `claude-opus-5`; `claude-fable-5-2`, `claude-fable-5-1` and `claude-fable-5`; and `claude-mythos-5-2`, `claude-mythos-5-1`, `claude-mythos-5` and `claude-mythos-preview`. All are among the supported models for the Claude API bash tool (`bash_20250124`), where the developer's application executes what the model requests.